**Q: Once I've written a verification skill for Claude Code, what are my options for triggering it?**

There are four: standalone, embedded, chained, or tied to a PR. Delba de Oliveira's July 22, 2026 article "Building verification loops in Claude Code with skills" advises matching the check to where it runs. A standalone check is one you invoke deliberately after the artifact exists. An embedded check fires automatically as part of the skill that produces the work. In a chain, one skill calls another at its end. The fourth option ties the check to a pull request.